Artifact watching in Claude Code, Anthropic's agentic coding tool, has a limit on how many published artifacts one local session can watch at the same time. Version 2.1.299 raised that limit to 25. The earlier limit was 10 artifacts at once. The changelog lists the change as an improvement and states it for local sessions.